A customer-feedback tool summarizes survey responses. To be thorough, its developer told the agent to always use its many-agent batch mode. Now a product manager who asks about five comments triggers the same machinery as one who uploads a quarter's worth, and token use has climbed.

The batch mode is dynamic workflows in Claude Managed Agents (beta), where the agent starts a workflow run for work with many pieces. The agent needs a `system` prompt line saying when to start a run, but that line should not be unconditional. Every agent in a run uses tokens, so runs should be kept to the tasks that need them.

The developer replaces "always" with a condition:

```
Start a workflow run only when a request covers hundreds of survey files. Handle small requests yourself.
```

The `workflows` setting stays on, so large uploads can still use a run.